**Q: I'm pretty new to this. In my Zoom Video SDK web app, how do I find out when someone else turns their camera on or off, so the page can keep up?**

You listen for an event. Video rendering in the Zoom Video SDK for Web is event-driven, and the Zoom plugin's video-sdk/web skill (in Anthropic's knowledge-work-plugins repository) says an app must listen for events to render participant videos properly. The one for camera changes is `peer-video-state-change`, whose payload holds `action` and `userId`. On `'Start'`, attach that participant's video and append the returned element. On `'Stop'`, detach it.

```javascript
client.on('peer-video-state-change', async (payload) => {
  const { action, userId } = payload;

  if (action === 'Start') {
    const element = await stream.attachVideo(userId, VideoQuality.Video_360P);
    container.appendChild(element);
  } else if (action === 'Stop') {
    await stream.detachVideo(userId);
  }
});
```